**When a GitHub OAuth app is still needed for the local connector**

A GitHub OAuth app is optional for the local GitHub connector in Claude Desktop 20.10192.0 or later on third-party inference, but three cases call for one:

- Limiting the token: with no app, Claude has all the access of the user's GitHub CLI sign-in, bounded by the entry's `toolsets`, `readOnly` and `toolPolicy`.
- Approving or auditing Claude separately: with no app, GitHub treats Claude's requests as coming from GitHub CLI.
- A GitHub Enterprise Server address that includes a port: GitHub CLI can't sign in to it.